The stakeholder-update skill in Anthropic's product-management plugin recommends writing an Architecture Decision Record (ADR), a document that preserves an important decision, in five cases. These are strategic product decisions (which market segment to target, which platform to support), significant technical decisions (architecture choices, vendor selection, build vs buy), controversial decisions where people disagreed, decisions that constrain future options (choosing a technology, signing a partnership), and decisions people are expected to question later.